Effort, the parameter that controls how deeply Claude Fable 5.2 thinks, replaces the manual thinking budget for Messages API code coming from Claude Opus 4.6 or earlier. Delete this setting, which returns a 400 error on Claude Fable 5.2, and choose an effort level instead:

```text
thinking: {type: "enabled", budget_tokens: N}
```

Claude Fable 5.2 supports five effort levels and defaults to `high`. In the same edit, remove the three sampling parameters `temperature`, `top_p` and `top_k` from the request.